*Surely the org-wide "Enable Claude Tag in Slack" toggle overrides everything beneath it?*

It's a default, and Slack workspaces and channels can store their own `enabled: true`. After an organization owner turns the default off, audit every channel and workspace, then clear `enabled` on each workspace and each unapproved channel that stores `true`. Leave the approved channels' values in place.

Clearing means sending `null` through the Claude Tag API (beta, Claude Enterprise organizations only), so that the setting is inherited again. This Python SDK request does it for one workspace:

```python
client = anthropic.Anthropic()

workspace = client.beta.organization.claude_tag.slack_workspaces.update(
    "slws_011CZkZnWa7xPc3uJfZe5LgT",
    settings={"enabled": None},
)
```

Turn Claude on in approved channels beforehand, since these steps turn it off in channels that are in use.